An input-token trigger for context editing takes two construction steps in Java. First the trigger is built as a separate object, and then that object is handed to the builder of the edit strategy, for example `BetaClearToolUses20250919Edit`. The Claude API Java SDK names the trigger class `BetaInputTokensTrigger`. The two steps cannot be collapsed into a single `.inputTokensTrigger(N)` call, because the edit builder offers no such method. Context editing is beta, so the finished request goes to `client.beta().messages()`.